**My CLI should print Claude's reasoning and its answer under separate labels. How do I tell the two apart in Rust?**

A response from the Claude API Rust SDK (the `anthropic` crate, in beta) holds its parts in `message.content` as `ContentBlock` values. With extended thinking enabled, iterate over them and match on the variant. A `ContentBlock::Thinking` block carries its content in `block.thinking`, and a `ContentBlock::Text` block carries it in `block.text`.

```rust
use anthropic::types::messages::ContentBlock;

for block in &message.content {
    match block {
        ContentBlock::Thinking(block) => println!("[reasoning] {}", block.thinking),
        ContentBlock::Text(block) => println!("[answer] {}", block.text),
        _ => {}
    }
}
```

Keep the last arm. The wildcard `_ => {}` is always required on a `ContentBlock` match, because the API can add new variants.